`defer_loading` belongs to tool search on Claude Platform, the feature also known as the tool search tool. It is one of several tool-related identifiers on the Claude API and should be kept apart from the others: `tool_addition` and `tool_removal` come from mid-conversation tool changes, and `inline-tools-2026-09-15` is the beta for defining a tool inside a message.